The README of the Clinical Trial Protocol skill in anthropics/healthcare carries a disclaimer headed "NOT MEDICAL/LEGAL/REGULATORY ADVICE". It states that generated protocols do not substitute for professional biostatistician review, FDA Pre-Submission meetings or legal review. A further disclaimer calls consultation with clinical trial experts, biostatisticians and regulatory affairs specialists essential, on the grounds that clinical trial protocols are "complex, high-stakes documents requiring expertise across multiple disciplines."